**Which step of an agent can run as a batch**

An agent pipeline often begins by giving every incoming item a quick read to decide which ones deserve the full agent. That triage or classification pass needs one request and one response per item, with no tool calls going back and forth. It is the natural step to move to the Batch API on the Claude Platform, whose asynchronous requests are single-shot and have no mid-batch tool loop. The multi-turn, tool-using part of the agent stays outside the batch.